Boto3 is an AWS SDK for Python that can call Claude on Amazon Bedrock directly, as an alternative to Anthropic's client SDKs, which also support Bedrock. It is installed with:

```bash
pip install "boto3>=1.28.59"
```

In an `InvokeModel` call made through Boto3 or another AWS SDK, the developer writes `anthropic_version` into the request body. The Anthropic SDK's default API version, `2026-10-21`, has no effect on such requests.